**List Organization Rate Limits (Claude API)**

List Organization Rate Limits is a Claude API endpoint reached with `GET /v1/organizations/rate_limits`. It returns the Messages API rate limits for your organization. The result is organized by rate-limit group, so each entry pairs a group, such as a model family, with the limiter values configured for it. All of its query parameters (`group_type`, `limit`, `model` and `page`) are optional.